From a shell, a developer can request thinking between tool calls under a manual thinking budget by piping the request body as YAML into the `ant` CLI and naming the beta with `--beta`. The example uses Claude Sonnet 4.6, where this header works but is deprecated:

```bash
ant beta:messages create --beta interleaved-thinking-2025-05-14 <<'YAML'
model: claude-sonnet-4-6
max_tokens: 16000
thinking:
  type: enabled
  budget_tokens: 10000
tools:
  - name: database_query
    description: Query the product database.
    input_schema:
      type: object
      properties:
        query:
          type: string
          description: The database query.
      required:
        - query
messages:
  - role: user
    content: "How many units of product A are in stock?"
YAML
```

Python code reaches the same Claude API beta Messages interface through `client.beta.messages.create(..., betas=["interleaved-thinking-2025-05-14"])`.